`/eval-builder` is a Claude Code command that measures code reviews. It has two uses with `/code-review`, the command that looks for bugs in your branch's changes. It shows which of your repository's past bugs `/code-review` catches, and it tests a change to `REVIEW.md`, the file holding project rules for reviews, before you merge that change.

```text
/eval-builder
```